One response can come back from Claude Platform even though two models worked on the request: the first refused it, and the API itself ran it again on a second. That behavior is offered as a beta on Claude Models on Google Cloud (Anthropic managed) and as a beta on the Claude API. The feature is called server-side fallback, and the beta header that goes with it is `server-side-fallback-2026-07-01`.